**Q: New to Claude Code here. The review flags things that turn out not to be bugs. Is there a setting to make it only tell me what it's really sure about?**

Pass a lower effort level to `/code-review`. The effort level trades coverage for confidence. At `low`, the review reports the findings it is most confident in, so you see fewer false positives:

```text
/code-review low
```

From `medium` through `max`, the review broadens its coverage. When you want a wider search for bugs, type a higher level, as in `/code-review high`. Claude Code remembers a level that you type interactively and reuses it on later runs where you type none, so `low` stays in effect until you type another level.